A "most recent" widget on a yacht builder's staff portal takes the first item of each list it fetches. For Claude events that works, yet for chats it shows the oldest conversation, and the developer suspects a caching bug.

The real cause is that sort order differs across Compliance API endpoints:

- Activities come newest first, as do local and remote sessions.
- Chats and chat messages come oldest first.
- Session messages come oldest first by default.
- Organization, project, user, role, and group endpoints have an endpoint-specific order.

The first chat returned is the oldest by design. Paging follows the same logic: a cursor parameter such as `after_id` sets only the page direction, and the endpoint's sort order sets the time direction. On the Activity Feed, `after_id` reaches older activities, because that list runs newest first.